**Q: Does `hillclimb` always come back with a cheaper config?**

No, a search can finish without keeping anything. Anthropic's second run of the Claude API skill's `hillclimb` configuration search on tau2-bench retail did exactly that. It started from Claude Sonnet 5 at the default effort with prompt caching on, at 79.5% and $0.062 USD per task on the held-out tasks, with a pass-rate floor of 45 of 57 (78.9%). Effort at `low`, two prompt edits, and both together each scored 77.2%, which is under the floor. They also saved only 10% to 14%, short of the search's 15% cost gate, the minimum saving it required.